**Creating a plugin from a pipeline's first build**

The first build that a release pipeline uploads to the Plugins API for Claude Enterprise organizations creates the plugin and is served right away. Keep its ID, which comes back as `latest_version_id`. The creating request is:

```
POST /v1/organizations/plugins
```

For the library marketplace, no marketplace needs naming. To target a specific one, list the organization's manual marketplaces and send the chosen ID as `marketplace_id`:

```
GET /v1/organizations/plugin_marketplaces?owner_type=organization&source=manual
```